The text of an agent's thinking cannot be pulled from a Claude Managed Agents event stream, with or without live previews (events emitted during generation). Opting in yields an `event_start` that signals thinking has begun, and then no deltas at all. Waiting for the buffered event that closes the preview does not help, since it carries no thinking content. What the client gets is purely a progress signal, under the event type `agent.thinking`.